**Typed exceptions instead of message matching**

Typed exceptions are the per-status classes, such as Python's `anthropic.RateLimitError`, that Anthropic SDKs raise for Claude API failures. Error handling should rely on them and never on comparing message strings. Clauses run from the most specific subclass to the base class. Retryable errors (429, 500 and above, network failures) get clauses apart from non-retryable 4xx errors, though a 429 from a spend cap is not retryable. A distinct class exists per status to support this split, and a lone catch-all wastes it.